**Lesson format in AI Fluency for Scientists (beta)**

AI Fluency for Scientists (beta) on Claude Academy is made of short lessons, each of which takes 2 to 7 minutes. Most of its 40 lessons are hands-on exercises carried out in Claude. Lesson 38, "Run it twice", is an example: it takes 3 minutes and has the learner send a prompt to Claude in two new chats.